**User-invoked skill (Claude Code plugins)**

A user-invoked skill is a Claude Code skill that runs as a slash command, `/skill-name`. The template in the example-plugin README, from Anthropic's claude-plugins-official repository, gives its `SKILL.md` four YAML frontmatter fields: `name`, a short `description` for `/help`, an `argument-hint` such as `<arg1> [optional-arg]`, and `allowed-tools`, shown as `[Read, Glob, Grep]`.

```yaml
---
name: skill-name
description: Short description for /help
argument-hint: <arg1> [optional-arg]
allowed-tools: [Read, Glob, Grep]
---
```